**How reference session store adapters get their client**

The Claude Agent SDK's reference `SessionStore` adapters (S3, Redis and Postgres, in both TypeScript and Python) each take a pre-configured client instance. You build the backend client yourself and pass it in, which leaves credentials, TLS, region, and pooling under your control. With the TypeScript S3 adapter, copied from `examples/session-stores/s3`, the region is set on the `S3Client` given as `client`, and `bucket` names an S3 bucket your AWS account owns:

```typescript
const store = new S3SessionStore({
  bucket,
  prefix: "transcripts",
  client: new S3Client({ region: "us-east-1" }),
});
```